**Alias resolved or request rerouted?**

An eval asks the Claude API for one model name and the reply reports another. If the change is documented alias-to-snapshot resolution, the attempt stands. If it comes from anything else, including a capacity reroute or a provider fallback, the harness should fail that attempt in a loud, visible way. The value being compared is the `model` field of the response; a harness inspects it on a smoke case to begin with and asserts it on all calls afterward.